An amateur football league publishes weekly roundups that Claude Opus 5.6 writes from referees' match reports. The developer did add tags to the prompts, but hastily: reports are `<a>` in the roundup prompt and `<stuff>` in the season-review prompt, and ten of them sit side by side with nothing grouping them.

Two practices for XML tags in Claude prompts apply. First, tag names should describe their content and stay the same across prompts, so a match report carries one name everywhere. Second, content with a natural hierarchy should be nested. A set of documents goes inside `<documents>`, with each one in its own `<document index="n">`:

```xml
<documents>
  <document index="1">{{MATCH_REPORT_1}}</document>
  <document index="2">{{MATCH_REPORT_2}}</document>
</documents>
```

Both prompts then reuse this layout. The practices hold for current Claude models, meaning Claude 4.6 and later and Claude Haiku 4.5, where tags help Claude parse complex prompts unambiguously.